**`conversation_id`: default, destination and one warning**

`conversation_id` ties multiple Anthropic SDK requests together as a single conversation in OpenTelemetry traces. It has no value until you give it one, and it is set in code, since no environment variable is listed for it. Whatever ID you supply, such as `conv_42`, is written by the SDK to `gen_ai.conversation.id`. The content mode, which decides whether prompts and responses are recorded, doesn't hide this ID: both `metadata_only` and `content` export it. Keep personal data and secrets out of the value.